Ingrid leads a small product team planning how to measure the quality of its Claude prompts. Her draft schedule gives most of the sprint to the machinery that runs the tests and one afternoon to deciding whether answers are good.

The Claude Academy course "Claude with Amazon Bedrock" suggests that the difficulty lies the other way around. Its Python pipeline has three short functions. `run_prompt` merges a test case with the prompt template and returns Claude's output, `run_test_case` runs and grades one case, and `run_eval` loops over the dataset and collects the results. The structure might seem simple, but it is the foundation that most AI evaluation systems are built on.

The complexity comes in the grading logic, which evaluates whether Claude's outputs are correct, and in prompt optimization, not in the basic orchestration of running tests. Ingrid can adopt the three functions and move the saved time to graders and prompt revisions.